A museum educator has chosen a deep color and a pale one for a talk about a new exhibit, but he cannot decide which slides get which background.

Among its design ideas, the pptx skill in the anthropics/skills GitHub repository, where Anthropic publishes instructions that Claude loads for specialized tasks, recommends dark/light contrast and gives two ways to handle it. The first is what it calls a "sandwich" structure: dark backgrounds for the title slide and the conclusion slide, and light backgrounds for the content between them. The second is to commit to dark throughout, which the skill suggests for a premium feel.

Under the sandwich, his opening and closing slides take the deep color and the slides about individual artifacts take the pale one.